**Q: My understanding is that Claude skills only enter the context when they're needed, while MCP definitions are there from the start. Correct?**

Correct. Anthropic's article "Extending Claude's capabilities with skills and MCP servers" (December 19, 2025) separates the two on both loading and token behavior. Skills, the packages of procedural knowledge that teach Claude how to do a task, load on demand, when they are relevant. Anthropic notes that this on-demand loading preserves context. Model Context Protocol (MCP), which connects Claude to external tools, works the other way: it is always available once connected, and its definitions are loaded upfront. The article refers to progressive disclosure as the way skills load context on demand.